**Q: Imports succeed, but I want proof that scvi-tools can build and train a model on this machine before I start a long job. What's a minimal smoke test?**

The bio-research plugin in anthropics/knowledge-work-plugins includes one in its scvi-tools environment setup reference. After loading sample data, it registers the data with `setup_anndata`, using the `counts` layer and `cell_source` as the batch key. It then creates an scVI model with `n_latent=10` and trains for a single epoch:

```python
import scvi

adata = scvi.data.heart_cell_atlas_subsampled()

scvi.model.SCVI.setup_anndata(adata, layer="counts", batch_key="cell_source")
model = scvi.model.SCVI(adata, n_latent=10)
print("Model created successfully")

model.train(max_epochs=1)
print("Training works!")
```

The first message confirms that the model was created, and the second confirms that the one-epoch training run finished.